`pr-test-analyzer`, one of six agents in Anthropic's PR Review Toolkit plugin, examines the quality and completeness of test coverage. Its analysis takes in behavioral versus line coverage, critical gaps in coverage, the quality and resilience of tests, and edge cases and error conditions. According to the plugin's README, it is meant for use after creating a pull request, when adding new functionality, or to verify that tests are thorough. "Are there any critical test gaps?" is one of its listed triggers.